Parsing code that expects every tool call's `input` to hold the full text will sometimes find only a pointer to a file, and a saved result may amount to a path plus a brief preview. In transcripts of sessions from users' machines, which Claude Enterprise organizations read through the Claude Compliance API local session messages endpoint, this is how a connector call looks when its connector text was kept in a file.